The old tunnel client of a Claude Enterprise MCP tunnel on Docker Compose should go away only after the client using the new connect token has authenticated. Here `$NEW` is the second container and `$OLD` the original:

```bash
sleep 5; docker logs "${NEW:?}" 2>&1 | grep "at capacity" ||
  { docker logs "$NEW" 2>&1 | grep "relay authenticated" && docker stop "$OLD" && docker rm "$OLD"; }
```

Silence deserves one retry. If it stays silent, or prints `at capacity`, the original container is untouched and the second client is the one to remove. Success prints `relay authenticated`.